# Questions about `.mcp.json` servers before you trust a folder in Claude Code

A project's `.mcp.json` file lists MCP servers for Claude Code. Whether they connect before you grant workspace trust depends on the kind of session.

**Does Claude Code ask first?**
It asks in an interactive terminal session where you trusted only a parent folder, meaning you started outside a git repository in a subfolder of a trusted folder. It doesn't ask in a `claude -p` or SDK session in a never-trusted folder.

**Can the repository approve its own servers?**
With only the parent trusted, approvals in the repository's own settings are disregarded and you still get the question. Under `claude -p` or the SDK, approval makes no difference, because the servers connect either way. The SDK adds one condition: it loads them only if `settingSources` includes project settings.

**Why does `claude mcp list` say pending for a server that connected?**
In a never-trusted folder, that command continues to report the server as pending even though `claude -p` connects it.

**Which behavior does Remote Control follow?**
A Remote Control session started in a subfolder of the directory served by `claude remote-control` follows the `claude -p` behavior, so the servers connect unasked. The exception is when you trusted that subfolder or its repository.

**How do I block one particular server?**
Add a `disabledMcpjsonServers` entry, and Claude Code rejects the `.mcp.json` server with that name. Do this before running `claude -p` in a repository you didn't write.